**One way to get a 400 right after a tool call**

Shortening Claude's last reply before resending it may look harmless, but in a Claude API tool-use conversation it can end the exchange with a 400 `invalid_request_error`. The rejection happens when the application continues after a tool call and the edits have altered content that cannot be modified. That content is the `thinking` and `redacted_thinking` blocks of the latest assistant message. Both block types are covered, so the safe practice is to resend the entire message exactly as Claude returned it and add the `tool_result`, the block carrying the tool's output, afterward.